`anthropicaws.ClientConfig` is the configuration value for Claude Platform on AWS in the Anthropic Go SDK, where support is available in beta. You pass it, along with a context, to `anthropicaws.NewClient(ctx, cfg)` to build a client. The workspace is identified either by the config's `WorkspaceID` field or by the `ANTHROPIC_AWS_WORKSPACE_ID` environment variable.

```go
import anthropicaws "github.com/anthropics/anthropic-sdk-go/v2/aws"
```